**Questions before starting "AI's constitution, pedagogy, and you"**

*Where does this lesson sit, and how long does it take?*
It is the eighth lesson of AI Fluency for K-12 Educators, a Claude Academy course. Plan on roughly 20 minutes, which includes a 6-minute video. The lesson after it brings everything together in a complete end-to-end 4D workflow on a real task from your own work.

*What should I have ready?*
Bring your context document. You began it in the lesson The 4D Framework and added your ethical commitments to it in Ethics & responsible AI use. In the exercise, you ask AI to turn that document into a short, clean AI value document, a personal statement of your intentions, principles, and boundaries.

*Could I use a list of best practices instead?*
The course advises against generic best practices as the basis. A personal set of AI values works only when it reflects the way you really work, so the exercise builds a first draft from your own context.

*Does a colleague need to approve my values?*
No. Sharing them with a colleague is a stretch goal, and its aim is comparison. The course asks you to find where the two value sets diverge and to consider what that reveals about the influence of context and role on values.

*What will I reflect on at the end?*
One prompt imagines a new teacher asking how you think about using AI in your work, and asks which single sentence from your document you would share first.